**Why a dev server doesn't see a variable that Claude's session has**

Suppose you put a key in a saved environment (an entry in the environment selector) or in `~/.claude/settings.json`, and your dev server in Claude Desktop's Code tab never gets it. That is expected, because dev servers read neither place. Three locations work while keeping the secret out of `launch.json`: an `export` line in the shell profile on macOS or Linux, the user or system environment variables on Windows, and, on every platform, the local environment editor when it is available. The dev server picks up the value once Desktop has been restarted.